The marketing workflow in Anthropic's Claude for small business can build a posting calendar that covers two weeks. The calendar uses product shots from the owner's store and comes with written captions. All of it, the schedule, the images and the captions, is presented for the owner's approval. Anthropic frames the workflow as a way to keep signups high.